A team comparing deployment options for its agents may try to reuse Anthropic's listed rates, such as $0.08 USD per session-hour of runtime, for an Amazon Bedrock estimate. That would be a mistake, because AWS does the billing on Bedrock and those rates don't apply there. If the team is weighing a self-hosted deployment instead, it gets pricing by contacting its Anthropic account team. Both points concern the pricing of Claude Managed Agents.